Priya, a backend engineer at a logistics company, learns best by watching something get built, and she has questions about permissions in her team's Google Cloud project that she would like to ask someone directly. A webinar from Anthropic and Google Cloud, titled "Build Agents with the Claude Platform on Google Cloud," was scheduled for November 17, 2026, from 10:00 to 11:00 AM PT. Its plan matched what she wanted: an agent coming together step-by-step, a look at how setup and governance work in a Google Cloud project, and questions answered live in the chat. The featured speakers were listed as Roy Arsan (Applied AI, Anthropic), Ivan Nardini (Developer Relations Engineer (AI/ML) at Google Cloud) and Esra Duygun (Machine Learning & AI Specialist at Google Cloud).